Nearly $10 trillion in assets is the amount that investment professionals manage while relying on one company's data and intelligence foundation, by that company's own account. Quoted on Anthropic's page for Claude for Financial Advisors, it said that collaborating with Anthropic puts its portfolio intelligence into Claude and gives clients access to it "wherever they work." The figure and the claim both come from Addepar.